**`plugin_deleted`: the object returned after a delete**

`plugin_deleted` is the `type` of the object that the Claude Enterprise Plugins API returns when a plugin has been deleted. It carries the plugin's ID twice, once in `plugin_id` and once in `id`. In the Python SDK, the object comes from `client.organization.plugins.delete`. Receiving it means the irreversible deletion has already happened.

```python
client = anthropic.Anthropic()

deleted_plugin = client.organization.plugins.delete("plugin_01Hq3vX8kZcN2mB7pR4tY9wL")

print(f"plugin_id: {deleted_plugin.plugin_id}")
```

```json
{
  "type": "plugin_deleted",
  "plugin_id": "plugin_01Hq3vX8kZcN2mB7pR4tY9wL",
  "id": "plugin_01Hq3vX8kZcN2mB7pR4tY9wL"
}
```